**Morning briefing prompt for Claude Cowork**

The morning briefing prompt from Claude Academy's "Daily bookends" use case is meant to be copied into Claude Cowork with the Daily folder as the working folder. It names four sections, caps the length and sets up the evening wrap, which the Productivity plugin's `/update` skill logs:

```
Run my morning briefing. Tell me what's on fire, what's due, who's waiting on me, and the three things I should do first. Keep it under a page. Tonight I'll ask you to run /update and you'll write the wrap: what got done, what slipped, and what tomorrow opens with.
```